A hobbyist building a home-automation config assistant in Python wants reminders to Claude Fable 5.1 that expire after one turn. He also wants typed variables so his editor can check the message and tool lists, and he is unsure which client method to call.

Such reminders are turn-scoped system messages, `role: "system"` entries with `clear_at: "next_user_message"`. They are in beta, so the Python SDK call goes through `client.beta.messages.create` with the header name in `betas`, and the types come from `anthropic.types.beta`:

```python
import anthropic
from anthropic.types.beta import (
    BetaMessageParam,
    BetaToolParam,
    BetaToolResultBlockParam,
)

client = anthropic.Anthropic()

response = client.beta.messages.create(
    model="claude-fable-5-1",
    max_tokens=16000,
    betas=["mid-conversation-system-clear-at-2026-08-21"],
    tools=tools,
    messages=messages,
)
```

He annotates `messages` as `list[BetaMessageParam]`, `tools` as `list[BetaToolParam]`, and each turn's collected tool output as `list[BetaToolResultBlockParam]`.